While investigating why a recipe chatbot's long prompt isn't being reused, a Go developer adds a troubleshooting field to each request. The opening turn has no earlier message to point at, so he passes an empty struct and then finds that the field was never sent.

That field is `Diagnostics`, which requests cache diagnostics for prompt caching on the Claude API and belongs on every turn. In the Anthropic Go SDK, an empty `anthropic.DiagnosticsParam{}` sends nothing. The first turn therefore needs an explicit null, built with the `param` package:

```go
import "github.com/anthropics/anthropic-sdk-go/v2/packages/param"
```

```go
Diagnostics: anthropic.DiagnosticsParam{PreviousMessageID: param.Null[string]()},
```

Later turns swap the null for `anthropic.String(previous.ID)`, where `previous` is the message returned by the turn before.